Market Context is the third scan category in Step 1 of the morning-note skill from Anthropic's anthropics/financial-services repository. Under it, Claude is told to check four things: overnight futures and pre-market moves, the performance of sector ETFs (exchange-traded funds), commodity or currency moves that are relevant, and the key economic data releases scheduled for the day. It sits beside the Earnings & Guidance and News & Events categories.